Claude API spans that can't be attributed to any end user call for a look at both your setup and your data. On the setup side, every Anthropic SDK language except C# needs the W3C baggage propagator registered with OpenTelemetry, and TypeScript needs a context manager as well. On the data side, confirm that no email address appears in the ID. Finally, a HIPAA or FERPA data-handling restriction between your organization and Anthropic stops the API from recording it. The attribute that these checks concern is `user.id`.